PR Steward makes auto-fix unavailable on a GitHub pull request that it is watching: if you ask to auto-fix that pull request, the request fails. Auto-fix is the feature that works on failing checks and review comments in your own sessions, while PR Steward does similar work as the Claude GitHub App. A watched pull request has the `claude-pr-steward-watching` label. PR Steward is in public beta on Team and Enterprise plans.